# Code review: paging through memory stores on Amazon Bedrock

This bash script pages through the Claude API's beta List Memory Stores (Amazon Bedrock) endpoint and uses `jq` to print the names of stores that the caller created.

```bash
BASE="https://bedrock.$AWS_REGION.amazonaws.com/anthropic/v1/memory_stores"

fetch() {
  curl -s "$1" \
    -H 'anthropic-version: 2026-10-21' \
    -H 'anthropic-beta: managed-agents-2026-04-01' \
    --aws-sigv4 "aws:amz:$AWS_REGION:bedrock" \
    --user "$AWS_ACCESS_KEY_ID:$AWS_SECRET_ACCESS_KEY" \
    -H "x-amz-security-token: $AWS_SESSION_TOKEN"
}

url="$BASE?created_by_me=true&limit=500"
while true; do
  body=$(fetch "$url")
  echo "$body" | jq -r '.data[].name'
  next=$(echo "$body" | jq -r '.next_page')
  [ "$next" = "null" ] && break
  url="$BASE?page=$next"
done
```

**Approved.** The `fetch` function targets the regional Bedrock host and signs with AWS SigV4 for `aws:amz:$AWS_REGION:bedrock`, supplying the access key ID, the secret key and the session token in `x-amz-security-token`. The two optional headers, the `anthropic-version` string and the `anthropic-beta` array, carry `2026-10-21` and `managed-agents-2026-04-01`. The exit test is also right. A response holds the stores in `data`, and its `next_page` is either a `page_...` cursor or `null` at the end.

**Change 1.** `limit=500` is out of range. The page size tops out at 100, and it is 20 when left unset.

**Change 2.** The last assignment drops `created_by_me=true`. A cursor passed as `page` carries no filters, so each request has to state them again.

The corrected lines keep the query in one variable:

```bash
QUERY="created_by_me=true&limit=100"
url="$BASE?$QUERY"
# inside the loop:
  url="$BASE?$QUERY&page=$next"
```

The script passes the cursor along untouched, which suits an opaque value.